Overlong replies in a Claude API application call for a limit counted in tokens, and there are two with different reach. One is a count that spans every request in the loop and stays visible to the model, with no enforcement behind it; that signal is the task budget. The other applies to a single response, is hidden from the model and is enforced by the API itself; that stop is the `max_tokens` parameter.